To keep any one exported span from carrying very long prompts, responses or tool data to a collector, a Claude API telemetry destination (beta) can hold a per-span byte cap. Before the span is sent, the API trims longer content down to that cap; with no cap, only the API's own maximum restricts the size. The cap matters when spans include content, that is with `content_mode` set to `content`. It is stored as the int32-or-`null` field `max_content_bytes` within the destination's `traces` object.